Fortune 200 companies, global banks and leading healthcare providers are among the enterprises served by an agentic cyber defense platform profiled in a Claude customer case study. The company behind that platform is Vega, classed in the study as a startup in the cybersecurity industry and located in North America. The study's product field names the Claude Agent SDK, and its partner field names AWS.